**Skills on the Claude Platform**

Skills package a procedure once so that it can be reused across API calls on the Claude Platform. They are one of the ways to extend a Claude agent beyond the developer's own code. The Claude Platform 101 course teaches Skills next to two other extensions: Anthropic's built-in tools (web search, code execution, web fetch) and MCP servers, which connect Claude to third-party tools.